**Q: Stuck on how the shopping agent should know who the customer is and pass them to our checkout. Any guidance in the commerce-agents repo?**

Yes, read the backend guide in the Claude for commerce repository (https://github.com/anthropics/commerce-agents). It serves developers who adapt the blueprint by hand and walks through four topics: identity and credentials, ordered flows, checkout hand-off, and products with options. Your two problems fall under the first and third.

For the checkout part, keep the design in mind: no method on the shopping agent's backend interface places an order or moves money. The agent fills the cart and stages a summary that the customer confirms in your app.